**We want a lead agent in Claude Managed Agents that hands work to a few specialists. A teammate says dynamic workflows have to be switched on as well. Is that right?**

Both things live in one optional field of `agents.create()`, called `multiagent`. Its shape is:

```
{type: "multiagent_20261001", subagents: {type: "enabled", predefined_agents: [...]}, workflows: {type: "enabled"}}
```

The `subagents` part holds the roster: the agents you list in `predefined_agents` are the ones your lead agent may delegate to. On workflows, your teammate has it backwards. The `workflows` part controls dynamic workflows, and they are on unless you disable them. What you do need to add is the system-prompt line for runs. An agent can also be created without `multiagent` at all, since the field is not required.